The Voltn connector for Claude, which works with files on the European file sharing platform Voltn, lists a group of tools for finding, browsing and reading content. They include `search`, `browse_folder`, `list_roots`, `recent_files`, `resolve_path` and `get_path`, along with `file_info`, `read_file`, `download_file` and `get_download_url`. All ten names appear in the tool list on the connector's page in the Claude marketplace.